A team lead at a climbing-gym membership platform is writing an onboarding checklist for two new hires. They will maintain prompts for Claude Sonnet 5.6 (`claude-sonnet-5-6`), which answers members' booking questions. Her draft says "learn to write prompts" and links to nothing, because the team's knowledge lives in scattered chat messages.

Anthropic's Prompting best practices guide is the reference to put on the checklist. Prompting guidance for Claude comes in two kinds, and the guide holds both: general guidance on prompting Claude, and model-specific guidance that concerns particular models.

The checklist can therefore have two reading steps. The new hires start with the general advice, then look through the model-specific advice for whatever applies to Claude Sonnet 5.6. To practise, they can write and test prompts in a browser with the Claude Console at https://platform.claude.com/. If the platform later switches models, the model-specific guidance is the part to reread.